**Is MCP elicitation out of preview yet, and which plans get it?**

Yes. Anthropic announced in the Claude changelog that elicitation for the Model Context Protocol (MCP) became generally available in both Claude and Claude Code on the Pro, Max, and Ultra plans. Elicitation is the feature that lets an MCP server pause a call to ask you for input with a form or a link. One condition applies on all three plans: the MCP server you are using has to support elicitation. Being on a Pro, Max, or Ultra plan does not by itself make a server without that support ask you for input.